Claude Tag Bundle repository lists, which name GitHub repositories that Claude can write to or only read from Slack, can change in two places. One is the Claude Tag API, a beta open only to Claude Enterprise organizations, and the other is claude.ai, where people edit the lists by hand. When both are used on the same Bundle, the later change wins. An API update takes no priority over a manual edit made after it, and a manual edit takes none over a subsequent API update.